**Q: Company-wide hook in Claude Desktop on 3P: managed settings or plugin?**

Both routes work. A hook, which runs at a set point in a session, can reach every user through Claude Code managed settings or through a plugin, and either way it runs in tasks, chats, and local Code sessions.

The deciding question is whether users may switch it off. Choose managed settings for a hook that users must not be able to turn off or change, because a user's `disableAllHooks` setting doesn't stop hooks delivered there. Plugin hooks are weaker on this point: in a local Code session, a user can turn them off with `disableAllHooks` in their own or a project's Claude Code settings.